Protected health information (PHI) may go into some Claude Code and Cowork features and must stay out of others once a Claude Enterprise organization applies the HIPAA configuration. A feature that falls under the Business Associate Agreement (BAA) with Anthropic can process PHI and is marked Covered. One that members can use, right away or after an Owner enables it, but that the BAA doesn't reach is marked Not covered, and PHI stays out of it. For a feature that can't be used at all under the configuration, coverage never comes up, and the mark is Not available.